"why did checkout errors spike last night?" is the kind of question a user can put to Claude about their logs in ordinary English. The example comes from the Claude marketplace listing for Sazabi, an observability and security platform. Questions like this are possible because Sazabi's connector gives Claude a way to work directly with the user's production data.